Prompt chaining breaks a complex task into smaller sequential steps, each with a separate prompt. As Anthropic's article "Best practices for prompt engineering for 2026" (November 10, 2025) describes it, every prompt handles one stage, and the output of that stage feeds into the next instruction. The technique cannot be implemented in a single prompt. It is typically implemented using workflows or programmatically, although a person can also provide the prompts manually after receiving each response.